Fatima, a QA engineer, started the C# `QuickstartClient` chatbot with a server path plus an extra flag, and it stopped with a message about an unsupported server script.

`QuickstartClient` is the C# tutorial's Model Context Protocol (MCP) client, which launches an MCP server and uses its tools. It supports Python, Node.js and .NET servers through this function:

```csharp
static (string command, string[] arguments) GetCommandAndArguments(string[] args)
{
    return args switch
    {
        [var script] when script.EndsWith(".py") => ("python", args),
        [var script] when script.EndsWith(".js") => ("node", args),
        [var script] when Directory.Exists(script) || (File.Exists(script) && script.EndsWith(".csproj")) => ("dotnet", ["run", "--project", script, "--no-build"]),
        _ => throw new NotSupportedException("An unsupported server script was provided. Supported scripts are .py, .js, or .csproj")
    };
}
```

Only a single argument is accepted. A `.py` file runs with `python`, a `.js` file with `node`, and an existing directory or `.csproj` file with `dotnet run --project <script> --no-build`. Anything else, including Fatima's two arguments, throws `NotSupportedException`, so she passes just the path.